Priya, a business analyst, worked out a new onboarding flow on a shared board with Claude. Her department keeps its process work in Miro, and she is about to redraw every box and arrow there by hand.

She can skip the redrawing. Claude Whiteboards includes "Send to," which is meant for continuing work on a board in another tool. It can send a board to Lucid, Miro, and Zoho Vani, and more destinations are being added over time. Priya uses "Send to" and sends the onboarding board to Miro.

If she wanted a file instead, she would click "Share," go to "Export," and choose PNG. Claude Whiteboards is in beta and available on Pro, Max, Ultra, Team, and Enterprise plans, on web, Claude Desktop, and Claude Mobile.